# Worked example: planning a study path for a product manual assistant

Priya is a developer whose app sells kitchen appliances. She wants to add an assistant that answers questions about the product manuals, which are PDF files, and her team plans to use Claude through Google Cloud. She looks at the Claude Academy course "Claude on Google Cloud" to see whether it fits.

**Is she the intended learner?** Yes. The course is meant for developers who want to add AI features to their apps. It deals with working with Anthropic models through Google Cloud's Agent Platform, spanning setup, prompting, tool use, RAG, agents and production deployment patterns.

**Finding the relevant passages.** Priya marks "Retrieval Augmented Generation" (RAG) as her main material, since it is an implementation guide for production RAG systems. From it she expects to learn text chunking and embeddings, hybrid search with BM25, multi-index architectures, reranking and contextual retrieval.

**Handling the files and supporting the answers.** Among the advanced Claude features in the course, PDF processing and citation generation bear directly on her project. The other two listed are vision capabilities and prompt caching, and she notes vision capabilities because the manuals contain pictures.

**Writing and checking the prompts.** For the prompts themselves, she will study the course's prompt engineering principles, which include XML tag structuring, example-based learning and output control. To judge whether those prompts work, she will use what the course teaches about designing and evaluating prompts with systematic testing workflows and automated grading techniques.